**Who is on the other end of the send button**

Grace, a privacy program manager, asks for a write-up of a new feature and mentions that she plans to post it to the all-staff mailing list.

Naming that list triggers the destination check in the `pia-generation` skill, which drafts Privacy Impact Assessments in the privacy-legal plugin of Anthropic's anthropics/claude-for-legal repository. Before producing output, the skill has Claude check where it is going. If the user has named a destination, such as a channel, a distribution list, a counterparty or "everyone", Claude is to ask whether it is inside the privilege circle, the group within which the protection holds.

According to the skill, these destinations waive the protection: public channels, company-wide lists, counterparty or opposing counsel, vendors, and clients (for work product). Grace's all-staff list is a company-wide list, so it is among them.